**Q: If a project is deleted, do its session transcripts survive?**

We use the new projects experience and read its sessions through the Compliance API's remote session endpoints. I'm planning a project cleanup and want to know what goes with each one.

**A:** They don't survive, whichever way the project is deleted. When a user deletes a project in the new projects experience, the sessions of its conversation and threads are deleted with it. Deleting such a project through the Compliance API also deletes its remote sessions.

After that, the remote session endpoints no longer return those sessions, and the transcripts aren't recoverable through the Compliance API. In your cleanup, retrieve any transcripts you want to keep first and delete the project afterward.